**Questions and answers: checking citations in legal drafts from Claude Cowork**

*What does `[verify]` mean in a draft?*
It marks material drawn from model knowledge alone. The drafting skills of the Litigation Legal plugin for Claude Cowork, `/brief-section-drafter` among them, apply this flag and also label each citation with the research source it came from. Confirm the flagged items before anyone relies on the memo.

*What does `/brief-section-drafter` produce?*
It writes a section of a brief in house style and keeps it consistent with the case theory. Each fact carries a citation, each case is checked and each argument ties back to the theory.

*Where does authoritative case law come from?*
The CoCounsel Legal (Thomson Reuters) connector surfaces relevant case law and regulatory guidance from authoritative content, so that each citation can be verified. Connectors give Claude direct access to your systems. You add one per tool that Claude should use, and permissions and access stay under your control.

*Why should a research memo prompt say "via Thomson Reuters"?*
Naming the provider directs the search to authoritative content. The result is citations that are verifiable and not merely plausible.

*How can a reviewer find unsupported statements quickly?*
Include this line in the memo prompt:

```
Cite every proposition to the source you relied on.
```

With a citation required for every proposition, the memo has to show its work, and a sentence that lacks support stands out at a glance.